Someone with a diligence meeting or expert call ahead can prepare for it with a slash command from Anthropic's GitHub repository anthropics/financial-services. The user supplies two things after the command, the company's name and then the type of meeting, as the argument hint in the command file shows:

```
argument-hint: "[company name] [meeting type]"
```

The command that accepts these arguments is `/dd-prep`, which belongs to the repository's private-equity vertical plugin and carries the description "Prep for a diligence meeting or expert call".